Code that parses a page of organization webhook endpoints from the Claude API needs the endpoints themselves, a signal about further pages, and the IDs at each end of the page. The beta call `GET /v1/organizations/webhooks`, sent with `anthropic-beta: webhooks-2026-10-07`, supplies these as `data` (an array of `BetaOrganizationWebhookEndpoint`), the boolean `has_more`, and `first_id` and `last_id`. Those two ID fields are typed as optional string or null, so a parser should accept a missing or null value. `last_id` can serve as the `after_id` cursor for the next page.